Group membership has to be in place before a Claude or Claude Console administrator commits a group mappings configuration. Group mappings tie Identity Provider (IdP) groups to roles and seat types under JIT or SCIM provisioning, and anyone who needs access must be placed in the right groups first. These people should be assigned to the IdP's Anthropic application already, from the time SSO was turned on. The last check is that each necessary group points to its intended role and seat type. With that confirmed, the administrator finishes by clicking "Save changes."